Couples using a wedding-planning app chat with Claude about their timeline, which lives in a hosted calendar. The planners want to approve anything drastic themselves, yet the calendar service also offers actions that wipe every event or publish the calendar.

A denylist in the MCP connector handles this. The connector is a beta Messages API feature for reaching remote Model Context Protocol (MCP) servers, and its `mcp_toolset` entry in `tools` decides which server tools are on. Denylisting write or destructive tools is the recommended approach for read-only assistants and for flows where a human confirms before state changes.

```json
{
  "type": "mcp_toolset",
  "mcp_server_name": "google-calendar-mcp",
  "configs": {
    "delete_all_events": {"enabled": false},
    "share_calendar_publicly": {"enabled": false}
  }
}
```

No `default_config` is set, so `enabled` keeps its default of `true` for all tools that are not listed. The developer therefore has to name each write or destructive tool that should be off.